An `error_code` of `file_not_found` in a text editor code execution result from the Claude API beta Messages endpoint (`POST /v1/messages`) belongs to a set of five codes. The other four are `invalid_tool_input`, `unavailable`, `too_many_requests` and `execution_time_exceeded`. Code that handles these failures should allow for the accompanying `error_message` being null instead of a string. The object that carries both fields has the type `text_editor_code_execution_tool_result_error`.